A museum's audio-guide team calls Claude through Microsoft Foundry (hosted on Anthropic) and keeps resending one set of exhibit photos whenever a curator asks for a new script. The lead developer wants to store each photo once and point to it afterward.

On that platform the Files API covers the job through the Messages API, where it is available on all models. An upload returns a `file_id`, and later requests refer to it in an `image` block. Images are supported on all current Claude models.

One design limit matters before he builds further. The Messages API is the only API listed for the Files API on Microsoft Foundry (hosted on Anthropic), and Managed Agents isn't listed there. Mounting photos in an agent session's sandbox is a Managed Agents technique, so on Foundry he plans around Messages requests that carry `file_id` references.